**Q: I'm updating a skill that already exists. I'd guess it's still worth collecting usage examples first. Correct?**

Correct. Step 1 of the six-step process in the skill-creator skill, found in Anthropic's financial-services repository, is to understand concrete examples of how the skill will be used, and the guide says this remains valuable even when working with an existing skill. Skip it only when the usage patterns are already clearly understood. Examples can come from two places: directly from the user, or generated and then validated with user feedback. The step concludes when there is a clear sense of the functionality the skill should support.